**Q: I'm new to writing for search. I have a draft page and can't tell if it adds anything beyond what's already out there. Which skill in the SEO Toolkit & AI Visibility - Automations.app plugin would judge that?**

The one you want is `ai-content-evidence-worthiness`. Its description in the plugin's Claude marketplace listing says it evaluates whether a page adds unique, verifiable information that is helpful to both AI and human search. Your draft is only one of four listed inputs. The skill also takes primary sources, original data and the audience task, so gather those along with the page draft when you use it.